The Data retention page of the Claude Console, at platform.claude.com/data-controls/retention, is where an organization reads bucket statuses for Enterprise Frontier Safeguards (beta). With **Organization** selected at the top of the page, the **Storage destinations** area gives the status of each customer-owned storage bucket, meaning the organization's own Amazon S3 or Google Cloud Storage bucket.